**Questions and answers: connecting Claude Code to outside tools and services**

*Can my phone stay quiet while I am at my computer?*
Yes, on Claude Code v2.1.181 or later. Point `CLAUDE_CLIENT_PRESENCE_FILE` at a file that an external tool, for example a screen-lock listener, creates when you unlock the screen and deletes when you lock it. As long as the file is present, Remote Control mobile push notifications for permission prompts and questions are skipped. Server mode is the exception.

*How do I control how often `apiKeyHelper` credentials refresh?*
Give `CLAUDE_CODE_API_KEY_HELPER_TTL_MS` an interval in milliseconds. A value of `300000`, for instance, means five minutes:

```bash
export CLAUDE_CODE_API_KEY_HELPER_TTL_MS="300000"
claude
```

*My SDK-created MCP server's tools appear with an `mcp__<server>__` prefix. Can they keep their own names?*
They can if `CLAUDE_AGENT_SDK_MCP_NO_PREFIX` is `1`. The prefix is skipped and the original tool names are used. The variable applies to SDK usage only.

*My third-party provider uses its own model identifiers. How do I get the effort parameter sent?*
Set `CLAUDE_CODE_ALWAYS_ENABLE_EFFORT` to `1`, which is meant for LLM gateways and third-party providers with custom identifiers. Every request then includes effort, even when Claude Code does not recognize the model ID as effort-capable.

*Does that risk failed requests on older models?*
Claude Code guards against it. Models that reject effort at the API, including Claude Opus 4.1, Claude Sonnet 4.5, Claude Haiku 4.5 and earlier models, remain excluded even with the variable set.